Setting up a new voice assistant, changing its configuration, handling phone numbers and calls, maintaining knowledge bases and actions, and running simulations of an agent are all tasks on the Synthflow AI voice-agent platform. Each of them can be done from inside Claude through a plugin in the Claude plugin marketplace called Synthflow, which links Claude to the platform by way of Synthflow's hosted MCP server.